An IT helpdesk bot walks employees through printer and network problems, often over dozens of quick exchanges. Every call to Claude resends the whole transcript, and the developer would like to send only what the employee just typed.

Resending is the default because the Messages API is stateless. Message threads, a beta feature of the Messages API, offer another route: the API can keep the conversation, so that each later request sends only the new messages.

A thread doesn't replace the bot's own storage. It is best-effort and short-lived, so the application still keeps the whole conversation. Developers should plan for a thread to expire 5 minutes after the last response that the API stored. The helpdesk bot therefore saves every turn in its own database, sends only new messages while the thread lasts, and has the full transcript ready to send once the thread is gone.